**Q: Is it true that one serious issue is enough for the triage-nda skill to rate an NDA RED, even if the rest is clean?**

Yes. The `triage-nda` skill in Anthropic's legal plugin (knowledge-work-plugins repository) classifies an NDA RED, meaning significant issues, when one or more listed problems are present. One is an NDA that is unilateral when mutual is required, or that runs in the wrong direction for the relationship. Another is missing critical carveouts, especially independent development or legal compulsion. Embedded non-solicitation or non-compete provisions also trigger RED, as do exclusivity or standstill provisions without appropriate business context. So does an unreasonable term, which the skill defines as 10+ years, or perpetual without trade secret justification.